A program integrity auditor at a Medicaid plan searches the claims tables for a flag that marks each claim as Medicaid, expecting that flag to select the right coding edits. He also asks whether his state's fee schedule gets downloaded for him.

In the fraud-detection skill of anthropics/healthcare, the routing doesn't come from a per-claim column. The `lob` argument is what sends the NCCI detectors D1, D2 and D11 to the Medicaid MUE/PTP tables, so the auditor should look at that argument and not at a claim field. On the second question, the skill's LOAD-CLAIMS guide says that state-specific Medicaid coverage policy, such as state plan amendments and fee schedules, is a per-customer feed. It is not ingested from a public source, so his state's fee schedule would have to arrive through his plan's own feed.